**Clinical trial search in AdisInsight for Claude: which fields?**

The Claude marketplace listing for the AdisInsight connector names five: compound, sponsor, indication, phase, and status. That means you can ask Claude to find trials of a given compound, trials run by a given sponsor, or trials for a given indication, and you can also look by a trial's phase or status. The trial data comes from AdisInsight's pharmaceutical drug and clinical trial intelligence database, powered by Springer Nature. Trial-related tools in the connector include `search_trials`, `get_trial` and `search_trial_companies`.